Reviewing a pull request for a real-estate chatbot, a tech lead finds a long function that inspects everything Claude sends and throws most of it away. The bot calls Claude on Vertex AI with `client.messages.create` and `stream=True`, which returns all the raw events of a streamed response, such as MessageStart, ContentBlockDelta and MessageStop. The chatbot only ever shows words to house hunters, so she suggests the Python SDK's simpler option. The `stream.text_stream` iterator of `client.messages.stream()` automatically filters out everything except the actual text content, which is usually what is needed for displaying responses to users.

```python
with client.messages.stream(
    model=model,
    max_tokens=1000,
    messages=messages
) as stream:
    for text in stream.text_stream:
        print(text, end="")
```

Code that has to react to the non-text events still needs the events themselves, since `text_stream` leaves them out.